**`bindResolvedPaths` for PreToolUse hooks**

`bindResolvedPaths` is a hook option that Claude Code 2.1.359 added on January 5, 2027. It was available for command and HTTP hooks on the PreToolUse event, which runs before a tool call. With the option, the hook received `resolved_paths`, the paths that symbolic links lead through, and the file tool call opened only those paths.